**`--config`, `--server-url` and positional commands in the MCP Inspector**

`--config <path>` makes the MCP Inspector web client load its server list from that file read-only: the Inspector never writes to the file and never seeds it with sample servers. `--server-url <url>` or a positional command supplies one ad-hoc server, held in memory:

```bash
npx @modelcontextprotocol/inspector node build/index.js
```

With any of these three launch forms, the list on the Servers screen cannot be edited.